**What name a Claude Code session answers to**

A session that you never named can still be addressed when Claude messages it from another of your Claude Code sessions, because Claude Code assigns a name automatically. If the session is interactive, you can find the assigned name in listings of running sessions. To pick the name yourself, for instance `api-worker` for a session handling API work, use either the `--name` flag or the `/rename` command.